# Worked example: one multi round-trip exchange in MCP 2026-07-28

The Multi Round-Trip part of the Model Context Protocol (MCP) 2026-07-28 schema has three types. `InputRequiredResult` is how a server says it needs additional input before completing a request, `InputRequests` holds the server-initiated requests that the client must fulfill, and `InputResponses` holds the client's answers.

Suppose a server needs a GitHub username and a generated answer to a question. It builds an `InputRequests` map. Each key is an identifier that the server assigns, and each value is a request object, here with a `method` and `params`. An elicitation request (`elicitation/create`) and a sampling request (`sampling/createMessage`) share the map:

```json
{
  "github_login": {
    "method": "elicitation/create",
    "params": {
      "mode": "form",
      "message": "Please provide your GitHub username",
      "requestedSchema": {
        "type": "object",
        "properties": { "name": { "type": "string" } },
        "required": ["name"]
      }
    }
  },
  "capital_of_france": {
    "method": "sampling/createMessage",
    "params": {
      "messages": [
        {
          "role": "user",
          "content": { "type": "text", "text": "What is the capital of France?" }
        }
      ],
      "maxTokens": 100
    }
  }
}
```

The client fulfills both and produces an `InputResponses` map. Its keys correspond to the keys of the `InputRequests` map, and each value is the client's result for that request:

```json
{
  "github_login": {
    "action": "accept",
    "content": { "name": "octocat" }
  },
  "capital_of_france": {
    "role": "assistant",
    "content": { "type": "text", "text": "The capital of France is Paris." },
    "model": "claude-3-sonnet-20240307",
    "stopReason": "endTurn"
  }
}
```

Under `github_login`, the elicitation result accepts and supplies the required `name`. Under `capital_of_france`, the sampling result gives an assistant message along with `model` and `stopReason`.